Anyone who opens a patient's medical record should be able to tell that the patient is taking part in a clinical trial. To ensure this, participation should be written into that medical record and not documented solely on the trial's case report form (CRF). A CRF that is the one and only record of inclusion is described as not acceptable by the NIH/FDA Phase 2 and 3 IND/IDE protocol template, an asset of the clinical-trial-protocol skill in Anthropic's anthropics/healthcare repository.